**Claude Sonnet 5.5 with `between_tools` started failing when I raised effort to `max`. Bug?**

*It ran fine for weeks at `medium`.*

That's expected. On Claude Sonnet 5.5, `"between_tools"` turns off up-front thinking at `low`, `medium` and `high` effort only, and the Messages API returns a 400 error at `xhigh` or `max`. This combination is valid:

```json
{
  "thinking": {"type": "between_tools"},
  "output_config": {"effort": "high"}
}
```

Swapping in another "off" value won't rescue the `max` request, since Sonnet 5.5 rejects both `"disabled"` and `"enabled"` with a 400. Its default is adaptive thinking, where Claude decides whether and how much to think. Keep the setting specific to this model as well, because every other Claude model returns a 400 error for `"between_tools"`.